A team building warehouse robotics software wants its CI pipeline to manage service accounts in the company's Claude organization. As a stopgap, an engineer signs in on his laptop with `ant auth login --profile admin --admin`, prints the token, and pastes it into the pipeline's secrets. The job soon fails with 401 errors.

The pasted token is short-lived, and nothing renews it in `ANTHROPIC_AUTH_TOKEN`. Getting a new one means rerunning the export or signing in again.

For CI and other non-interactive workloads, Claude Platform's answer is Workload Identity Federation (WIF). The pipeline mints its access token with WIF instead of logging in interactively. The token needs the `org:admin` scope and goes to the Admin API in the `authorization: Bearer` header. An Admin API key can't replace it here, because the service-account, federation-issuer, and federation-rule endpoints accept only an `org:admin` access token.